Suppose a developer runs several agents on Claude Managed Agents (beta) and wants code, instead of the Claude Console, to tell how much each agent or each individual session used. The grouping field decides the breakdown: `session_id` for a view by session, `agent_id` for a view by agent. Both groupings are made through the Usage and Cost Analytics API.